**Q: If my scheduler retries the commerce-agents morning digest, won't the agent end up applying the same store change twice?**

No. A repeat run of `run_morning_digest.py`, the script in Anthropic's commerce-agents repository that runs the merchant digest without an operator, can stage a change but never apply one. Two conditions produce that result. The config that the script builds keeps `require_host_approval` on, and the session starts with nothing approved.

Note the exact scope of the guarantee: staging is still possible on a retry, so a repeat run may leave a staged change behind. The scheduled-digest README states this limit alongside its advice to let the script's exit status drive retries.